# Diagnosis, validation and sign-off in Doppel's self-healing loop

Doppel, an anti-phishing company profiled in an Anthropic customer case study, uses Claude in a self-healing loop that turns detection mistakes into detection improvements. The loop begins with an outside signal: a customer corrects a verdict, an analyst reclassifies an alert, or a new threat vector appears. Claude triages the signal, deciding whether the gap lies in Doppel's understanding of email threats or in the pipeline itself.

When the gap is one of understanding, Claude diagnoses the miss and proposes a detection change. The case study holds that diagnosis has the highest accuracy bar in such a system, because the model's decision is distilled into the rest of the pipeline and a wrong call costs the most at this step. The model has to read the miss together with the classifier's reasoning and derive the general principle, instead of writing a rule around a single email. Doppel ran the loop on Claude Opus and moved it to Claude Fable in November. Victor Luo, a Machine Learning Engineer at Doppel, said, "Claude is a strong fit for the work that requires deep reasoning and cybersecurity judgment."

A separate Claude validator then checks that the proposal generalizes beyond the example. Changes that hold up against the evals go to a person for final sign-off, and the improvement carries through to Doppel's faster models.

Guardrails limit the loop. It may change detection logic but not the evals that grade it, and the proposing model never approves its own change. A change that fits only the examples it was shown surfaces as a regression on the sealed holdout, a test set the system doesn't see. Doppel also singles out noisy evaluation cases for extra scrutiny and caches judgments per case, gaining the statistical significance of multiple runs at a fraction of the cost.